To see, for each Workspace, whether Anthropic's human review applies and where retained inference data and transcript copies end up, a Terraform configuration first needs one beta value:

```hcl
betas = ["efs-2026-10-01"]
```

Without `efs-2026-10-01` in `betas`, Terraform does not read these settings. With it, the Anthropic Terraform provider's `anthropic_beta_workspaces` data source reads them as three read-only nested attributes named `human_review`, `safeguards_storage` and `transcripts_storage`. All three sit under each item's read-only `inference_data_privacy` attribute.